MCP prompts are the Model Context Protocol server primitive best suited to workflows that users trigger on demand. A prompt is defined in advance and then waits for a user action in the interface, for instance a button click or a slash command. Because users hold the control, prompts fit cases where a person should decide when a workflow begins.